**Troubleshooting: common planning mistakes with MCP tunnels**

MCP tunnels connect Claude to Model Context Protocol (MCP) servers inside a private network. They are available in Claude Enterprise and in research preview on Claude Platform. These entries correct assumptions that can send a plan in the wrong direction.

**"The tunnel is blocked until the network team opens an inbound port."**
No inbound firewall rule is needed. A tunnel's connections originate within your own network. Being unable to allow inbound traffic from Anthropic's IP addresses is in fact a reason to choose a tunnel.

**"Our MCP server is on the public internet, so we're setting up a tunnel for it."**
A server that is already reachable from the internet should be connected directly. Use the Messages API MCP connector, the Claude Managed Agents MCP connector, or a custom connector in claude.ai.

**"We have a tunnel for claude.ai, so our Messages API app is covered."**
A tunnel for members working in claude.ai is a Claude Enterprise tunnel. An app built with the Messages API or Claude Managed Agents uses Claude Platform. Using one server in both products takes access and a tunnel for each, so request access to the Claude Platform research preview and set up a second tunnel.

**"We don't know whom to ask about tunnels for our staff in claude.ai."**
For Claude Enterprise, your Anthropic account team is the contact for access.